A comparison built from typical tasks tends to crown the cheapest Claude model, because all the candidates perform alike there. The cost shows up later, on the tasks that the cheap model fails: a failed attempt still bills its tokens, and the retry bills again. Hard tasks also dominate spend without any failure; a research run of 20 problems put 43% of its spend into two of them. Testing models on the hardest tenth of the workload corrects for this, a rule known as pricing the tail instead of the median.